Nothing old is removed until members are on the new tunnel: that is the shape of the migration for a Claude Enterprise MCP tunnel that can't be upgraded in place. The new tunnel comes first, followed by its connectors, and then members move over. Teardown starts afterward with removal of the old connectors, continues with stopping the old install and archiving the old tunnel, and ends with deleting the old credentials. This sequence replaces a tunnel showing the banner "This is a beta tunnel".